**Q: etoro apparently had an AI agent sort out who owns which of its code repositories. What did it actually do?**

According to Anthropic's customer case study on etoro, the multi-asset social trading and investing platform, etoro's software architects needed 577 repositories mapped to business domains and owners. Their internal agent, one of more than 20 that etoro built on Claude Code, handled it in three parts. It did the mapping itself, it built a verification program, and it messaged each architect to review the results. The architects were therefore brought in as reviewers of the agent's output. etoro's agents work alongside architects, IT operations, DevOps, banking, finance, and marketing, and each has its own identity, memory, and sealed environment.